A consulting firm runs project-management agents whose users keep MCP tokens in their vaults. To save typing, the operator considers granting top-level access to every group whose name starts with `ops-`.

A pattern is the wrong choice for `admin` on a self-hosted Claude Managed Agents server. With single sign-on, an administrator sees and changes all agents, skills, sessions, vaults, and memory stores, and can also start a session that uses any user's vault. The role should go only to groups that you trust with every user's MCP tokens, and it should be mapped to exact group names.

In the issuer entry under `auth.issuers` in the settings file, the mapping names one group in full:

```yaml
roles:
  - group: cma-admins
    role: admin
```

The operator puts the few trusted people in that group and maps the remaining operations groups to `developer` or `user`.